Four stages of preparation precede the final API call when a platform on Claude Platform removes an Enterprise Frontier Safeguards (EFS) customer's profile that has a linked workspace. Traffic with the user profile ID ends and open Safety Cases close. Files and results are then saved or erased, since neither is possible later. Each linked workspace is irreversibly archived, and a 3-hour pause follows where a bucket was attached. The fifth step is the request that deletes the user profile.